**Getting more from an external connection**

Sunil, a backend developer at a ticketing company, linked Claude Code to his database but still explains the table layout in every session. He also tells teammates by hand whenever an important file changes.

His link uses MCP, the protocol that connects Claude to external services. Two Claude Code patterns build on it.

With **Skill + MCP**, MCP provides the connection and a skill, a markdown file of knowledge or instructions, teaches Claude to use it well. Sunil can write a skill that documents his schema and query patterns.

With **Hook + MCP**, a hook triggers external actions through MCP. A hook is an action that Claude Code runs at a lifecycle event. A post-edit hook can send a Slack notification when Claude modifies critical files, which replaces his manual messages.